**Environment variables in Claude Code**

Claude Code environment variables are named values, such as `ANTHROPIC_MODEL` or `API_TIMEOUT_MS`, that change how the tool behaves. Among the areas they cover are model selection, authentication, request routing and feature toggles. They are not the only configuration route. Many of the same behaviors can also be set with a field in a settings file, with a CLI flag passed to `claude`, or with a command typed during a session, `/model` being one example.